An open-source contributor clones an unfamiliar repository and works in it with Claude Code. The repository contains a committed symlink, a path that points somewhere else, and she wonders whether a shell command writing to an ordinary-looking project path could end up changing a file outside the project unnoticed.

Claude Code 2.1.287 changed the handling of this case. When a shell write goes through a repo-committed symlink onto a sensitive file, or out of the working tree, Claude Code names where the write lands and waits for a person. The change also covers lines with a `~` target. She is thus told the real destination of the write, which may differ from the path in the command, and the write does not proceed until someone responds.